**Decision guide: which skill in UGC Video Ads Skills - Automations.app fits the task?**

UGC Video Ads Skills - Automations.app is a plugin in the Claude marketplace for user-generated content (UGC) video ads. Its listing says the plugin's 17 skills deal with scripts, creator briefs, testimonials, product demonstrations, first-three-second hooks, captions, editing, vertical 9:16 production, creative variants, testing, measurement, localization and compliance. The questions below lead to three of those skills.

**Does a creator need production instructions?** Choose `ugc-creator-brief`. It prepares a UGC creator production brief that covers deliverables, proof, talking points, filming instructions, review and usage rights. It is the wrong choice for outreach, because it prepares the brief without contacting or booking creators.

**Is there existing material to check?** Choose `ugc-compliance-qa`. It reviews four kinds of material for a UGC video ad: a script, a storyboard, footage or an edit. The review looks at truthful claims, endorsements, disclosure, user consent, policy fit and production readiness.

**Does an experiment need a way to be measured?** Choose `ugc-attribution-testing`. The output is a measurement plan for UGC video ad experiments, and its components are clear metrics, attribution windows, conversion definitions and honest causal limits.

The word "review" can cause a mix-up between the first two choices. In `ugc-creator-brief`, review is one of the items included in the brief. In `ugc-compliance-qa`, reviewing is the job of the skill itself.